An engineer at a shipyard kept a single Claude Code conversation going for months. The developer of the yard's transcript viewer sees its opening exchanges vanish while the later ones remain, and hunts for a field that says whether the conversation is closed, expired or damaged.

No such field exists. In the Compliance API for Claude Enterprise, a local session (one run on a user's machine) has no server-side lifecycle status, so its object carries `updated_at` but no `status`. Retention governs visibility instead.

A local session is captured as the series of inference calls, the Claude API requests the client makes, and retention applies to each call individually. The oldest calls age out first, and `created_at` advances to the earliest one still retained. Once every call has aged out, the session is not returned. The viewer should treat a missing beginning as normal.